**Telling the model what each attached photo is for**

Attaching three photos to a QuickDesign command leaves nano-banana-2 or Seedance 2.0 R2V (reference-to-video) without instructions on their roles, the QuickDesign skill notes. The fix is to spell out the relationship in the prompt text, for instance by stating that the person from the first photo holds the product from the second and third. That statement is written with the numbered `@ImageN` labels.

```bash
--prompt "@Image1 holds @Image2 / @Image3 in her right hand."
```